Absolute paths are the expected form for `mount_path`, the field that says where a file is mounted in a Claude Managed Agents (beta) session. The value should begin with `/`, so `/notes.md` is the right way to write it rather than `notes.md`. Even in absolute form, the path is rooted under the session's uploads directory, which puts this Python SDK example at `/mnt/session/uploads/notes.md`:

```python
{"type": "file", "file_id": "file_abc123", "mount_path": "/notes.md"}
```